Supplying credentials to the beta Claude Platform on AWS client takes language-specific names. For an API key, use `apiKey` (TypeScript, PHP), `APIKey` (Go), `.apiKey()` (Java), `AwsClientOptions.ApiKey` (C#) or `Auth::ApiKey` (Rust). For an AWS access key and secret, use `awsAccessKey` and `awsSecretAccessKey` (TypeScript, PHP), `AWSAccessKey` and `AWSSecretAccessKey` (Go), `.awsAccessKey()` and `.awsSecretAccessKey()` (Java), `AwsClientOptions.AwsAccessKey` and `AwsClientOptions.AwsSecretAccessKey` (C#), or `Auth::provider()` with `aws_credential_types::Credentials` (Rust). The secret is `aws_secret_key` in Python but `aws_secret_access_key` in Ruby. A named profile goes in `awsProfile` (TypeScript, PHP), `AWSProfile` (Go), `.awsProfile()` (Java), `AwsClientOptions.AwsProfile` (C#) or `Auth::Profile` (Rust).